**Q: I allowed `Edit(*)` in Claude Code, but edits to a file outside my project folder still aren't pre-approved. Doesn't the star mean everywhere?**

For file tools it doesn't. An `Edit(*)`, `Write(*)`, or `NotebookEdit(*)` allow rule pre-approves the tool only in the working directories. To pre-approve paths outside them as well, write the bare name of each tool you want, such as `Edit` or `Read`:

```json
{
  "permissions": {
    "allow": ["Edit", "Read"]
  }
}
```

Bare names still don't cover every call. Writes to protected paths such as `.git` and `.claude` aren't pre-approved, and neither are reads from network paths. The `(*)` limit also depends on version: Claude Code before v2.1.317 treats the rule as the bare name, and later versions can too if Anthropic turns the limit off.